Looping over streamed items with Ruby's `for` keyword became supported in Anthropic's Ruby SDK on 2025-04-08:

```ruby
for item in stream
  puts item
end
```

This iteration style applied to the SDK's `Stream` objects, and it was flagged as a breaking change. Code that built enumerators from pagination classes also got a fix that day, covering the `to_enum` and `enum_for` built-ins. Both changes belonged to anthropic-sdk-ruby version 0.1.0-alpha.1.